**Which model do a workflow's improvised worker agents run on, and who names them? I never configured any of that.**

Those workers are inline agents: agents defined by the workflow, the program that your agent writes in Claude Managed Agents (beta). An inline agent uses the model of the session agent, meaning the agent that the session runs.

Its identity comes from the workflow. The name and description are the ones that the workflow gave it, and the server assigns a name if the workflow gave none. The system prompt is also the one that the workflow wrote. An inline agent doesn't have the session agent's system prompt, even though the two share a model.